The clinical-trial-protocol skill, a Claude Code skill in Anthropic's anthropics/healthcare GitHub repository, generates clinical trial protocols for medical devices or drugs. Among its prerequisites it lists FDA database access as built-in, with the purpose of researching FDA regulatory pathways. Step 1 of the workflow, the step that researches similar protocols, draws on six FDA device and drug databases: 510(k), PMA, De Novo, Drugs@FDA, Orange Book and Purple Book. The skill reaches each of them through direct FDA database URLs and specifies no generic web searches for these sources.